An integration that lists billing accounts in Zoom Phone uses the granular OAuth scope `phone:read:list_billing_accounts:admin` or `phone:read:list_billing_accounts:master`. One that fetches the details of a billing account uses `phone:read:billing_account:admin` or `phone:read:billing_account:master`. Both operations use the `read` action, and they are the only two endpoints in the Billing Account table of `granular-scopes.md`, the endpoint-to-scope reference that comes with the partner-built Zoom plugin for Claude.